**What does `/ship comes from the built-in plugin Ship` mean? I never installed any plugin.**

Ship is built in: it's the plugin that supplies Claude Code's pull request commands, `/ship` and `/steward`. You may also see the wording `Nothing started. Claude Code's built-in /ship comes from the Ship plugin`, or the equivalent for `/steward`. Work in this order. If the message names a setting, such as `disableBundledSkills`, remove that setting first. Next, in a terminal session on Claude Code v2.1.359 or later, run `/plugin` at the prompt, open the **Built-in** tab, and turn on **Ship**. When it was your organization that turned the plugin off, ask your administrator.